Sample parts, first article inspection and the Production Part Approval Process (PPAP) set the pace for qualifying a new supplier, which runs weeks to months. The time that can be recovered lies earlier, in the idle stretch before anyone begins looking for an alternate source. That dead time, and not requalification lead time, is the target of `supplier-escape-to-alternate-source`, Chain 5 of Anthropic's Claude for Manufacturing plugin.